**I've always understood that Claude starts from zero in each new API conversation. Can it really carry a lesson from one chat to the next?**

With the memory tool (`memory_20250818`) it can, because Claude writes what it learns to files that your application stores. The Claude Cookbook code review demo (for Claude Sonnet 4.6, dated May 22, 2025, with memory in beta) showed this cross-conversation learning. Reviewing a threaded web scraper, Claude stored a race-condition pattern covering symptom, cause, solution and red flags. In a new conversation about an async API client, it checked memory first and recognized the same shared-mutable-state bug without re-learning it:

```python
async def fetch_all(self, endpoints):
    for coro in asyncio.as_completed(tasks):
        self.responses.append(await coro)  # Same pattern!
```